A contractor writes a Rust client for a dental office's booking tool. The MCP call to reserve a slot completes, but the result itself is flagged as an error because the slot is taken. Her code labels every completed call a success, so that flag never reaches Claude.

The Rust client in the Model Context Protocol "Build an MCP client" tutorial (docs version 2026-07-28) passes the flag along. For a completed call it builds the `tool_result` block, which answers Claude's `tool_use` request, like this:

```rust
tool_results.push(json!({
    "type": "tool_result",
    "tool_use_id": id,
    "content": payload,
    "is_error": tool_result.is_error.unwrap_or(false),
}));
```

Here `id` comes from the `tool_use` block and `payload` is the forwarded result text. `is_error` copies the MCP result's own value and defaults to false when the server didn't set one.